**Cleanup and server-side rendering with the Zoom Meeting SDK in React**

Server-side rendering (SSR) may run into issues with Zoom's official React sample for the Meeting SDK for Web, because the sample performs a side effect at module top level by calling `preLoadWasm()` there. Cleanup is a separate question: the sample has no `useEffect` or other React lifecycle hook to do it. According to the partner-built Zoom plugin's zoom-meeting-sdk-web skill, the SDK covers that job through an init option named `leaveOnPageUnload`.

```tsx
ZoomMtg.preLoadWasm(); // top-level side effect, may cause issues with SSR

ZoomMtg.init({
  leaveUrl: window.location.origin,
  patchJsMedia: true,
  leaveOnPageUnload: true, // handles cleanup
  ...
});
```